HIPAA-ready organizations cannot use the Claude Enterprise feature that links Claude to MCP servers inside a private network, according to Anthropic's Claude changelog. For an organization outside that exclusion, access starts by contacting its Anthropic account team. The feature these two rules apply to is MCP tunnels, which Anthropic made generally available on Claude Enterprise.